**Q: Before I let cma-sandboxes touch my cluster, what objects will it actually create?**

A release of the cma-sandboxes Helm chart, from the anthropics/anthropic-cli repository, creates three groups of objects in its namespace:

- For the dispatcher: the `cma-dispatcher` Deployment, its Service and its RBAC.
- For the sandboxes: the `cma-sandbox` ServiceAccount, SandboxTemplate and SandboxWarmPool.
- For network control: the NetworkPolicies.

The chart does not install the Agent Sandbox controller or its resource types, and it does not create the namespace, the environment Secret, the TLS Secret or the CA ConfigMap. You supply those first. To review the objects before anything is applied, render the chart with `helm template` and read the output.